**We test our MCP tunnel with Compose and ship it with Helm. Does one way of launching the setup component cover both?**

No, the launch method follows the deployment type. The setup component of MCP tunnels on Claude Platform (research preview) is the `setup` binary inside the `mcp-proxy` image, and it provisions the tunnel and renews its server certificate. In the Compose environment, an operator starts it and names the subcommand, either `init` or `renew-cert`:

```bash
docker compose run --rm setup <subcommand>
```

In the Helm environment, you rely on the hooks and CronJobs that come with the chart rather than typing that command. Expect your test instructions to contain the Compose command and your production instructions to point at the chart.